`linkedin-ads-attribution` is a skill in the Claude marketplace plugin LinkedIn Ads Optimizer – Automations.app. It reconciles LinkedIn Campaign Manager with web analytics and CRM (customer relationship management) data. According to the plugin's listing, the reconciliation covers click/view windows, campaign categories, conversion deduplication and maturity.